**One error-handling style for cancel and list?**

*I'm wrapping the Claude Go SDK's message batch calls in a small package and want each wrapper to do `result, err :=` and return early. Can canceling and listing share that template?*

No, the two methods report failure at different moments. `client.Messages.Batches.Cancel` returns an `err` next to the batch, and you check it right after the call. `client.Messages.Batches.ListAutoPaging` returns only an iterator, and its failure is read from `iter.Err()` once iteration has finished.

```go
canceled, err := client.Messages.Batches.Cancel(ctx, batch.ID, anthropic.MessageBatchCancelParams{})
if err != nil {
    log.Fatal(err)
}
fmt.Println(canceled.ProcessingStatus)

iter := client.Messages.Batches.ListAutoPaging(ctx, anthropic.MessageBatchListParams{Limit: anthropic.Int(20)})
for iter.Next() {
    fmt.Println(iter.Current().ID)
}
if err := iter.Err(); err != nil {
    log.Fatal(err)
}
```

Your list wrapper therefore needs its error check placed below the loop.